A finance systems manager is tired of two things: correcting the same agent error week after week, and being pulled out of meetings to redirect jobs in progress. He asks what another company found most valuable on these fronts.

Yusuke Kaji of Rakuten addressed both in Anthropic's July 2026 article on Claude Fable 5. Rakuten's agents carried memory between runs: "Our agents with memory remember what went wrong in past sessions and avoid repeating those mistakes."

Kaji called not having to jump in and steer mid-run the biggest productivity win of all from Claude Fable 5. At Rakuten, the absolute number of tasks kept climbing, while the ones that truly needed a human stayed at a focusable level. That let his team spend its time on the decisions only people should make instead of stalling on human course-correction.